You have a Claude Managed Agents (beta) session open and want a Costco DCF model in .xlsx, graded against Markdown criteria stored in `RUBRIC_MD`, with more room to revise than the default 3 iterations. Build the event with a limit of five, then send it from Python:

```python
outcome = {
    "type": "user.define_outcome",
    "description": "Build a DCF model for Costco in .xlsx",
    "rubric": {"type": "text", "content": RUBRIC_MD},
    "max_iterations": 5,
}
client.beta.sessions.events.send(session_id=session.id, events=[outcome])
```

The agent starts on receipt, so no `user.message` follows. This graded goal is an outcome, delivered by `client.beta.sessions.events.send`.